Among its topics, Anthropic's Claude Code webinar series covers parallelizing Claude, which Anthropic presents as a route to major productivity gains. It also teaches how to embed Claude Code across the software development lifecycle (SDLC), from feature research through to CI/CD. A further topic is using the latest features Anthropic has shipped in the same way the Claude Code team uses them.